A stargazing app is stripping its observation-planning assistant back to basics for an experiment: no instructions, no tools, no add-on skills. The developer first left those settings out of the request, and nothing was removed.

On a Claude Managed Agents agent update (`POST /v1/agents/{id}`), omitted fields are preserved, so emptying a field has to be explicit. `null` clears `system` or `description`. For the array fields `tools`, `mcp_servers` and `skills`, either `null` or `[]` clears them:

```json
{"system": null, "tools": [], "skills": null}
```

After this update the agent has no system prompt, tools or skills, while its `description` and `mcp_servers` stay as they were because they weren't sent. Two fields can't be emptied: `model` and `name` can be replaced with another value but not cleared.